Phantom breakthroughs are apparent jumps in an eval score that come from arithmetic rather than from a better Claude API prompt, model or configuration. Two aggregation mixups produce them. One confuses a mean with a sum. The other confuses a per-rep figure with a per-case figure, where a rep is one repeated run of a test case. The guard against both is to recompute the reported number directly from the per-case `grade` values instead of accepting an aggregate field.